### `try`/`except ValueError`: what it must enclose

`try`/`except ValueError` is the guard against unparseable tool input when streaming from the Claude API in Python with eager input streaming. The SDK raises the error while the stream is being iterated, so the guard must enclose the iteration. With the beta streaming tool runner it goes around the `for ... in runner` loop. In a manual loop it goes around the stream, not merely the final-message read:

```python
try:
    with client.messages.stream(
        model="claude-opus-5-6",
        max_tokens=64000,
        tools=tools,
        messages=messages,
    ) as stream:
        for event in stream:
            print(event.type)
        response = stream.get_final_message()
except ValueError:
    retry_turn()  # application-defined
```